**Two evals compared: `golden.jsonl` and `routing_accuracy.jsonl`**

The support-desk example in Anthropic's `single-agent-loop-kit` repository, found at `examples/support-desk`, is a customer support agent built from a router and six subagents. Its `evals/` directory holds two evals, which are sets of test cases used to score the agent. They measure different things.

| | `evals/golden.jsonl` | `evals/routing_accuracy.jsonl` |
| --- | --- | --- |
| Scope | End-to-end tasks | The routing choice alone |
| What is checked | What the agent did and what it told the customer | Only which subagent was picked |

The routing eval is described as the older eval. Its single question is which subagent received the request, so it leaves out the actions taken afterward and the reply that reached the customer.

The golden eval grades both of those. It contains nineteen tasks, and each one has a `customer` field naming the customer who is signed in. The tasks fall into two groups with separate jobs:

- **t01 to t12** cover each domain.
- **t13 to t19** carry the tag `break-check`. These seven tasks are there to notice when a change breaks something.

The second group fits the way the kit works. It merges subagents that always run together, folds the remaining ones into the main agent one at a time, and compares scores on the same eval before and after each change.

The eval runner sits in the same directory as `evals/run_eval.py`. Passing it the `--help` flag shows its options.